**I assumed the Claude Desktop app had its own allowance, separate from Claude Code in my terminal. Where do I check what I've used in Desktop?**

The allowance isn't separate. Plan usage is shared across all your Claude Code surfaces, so the Code tab in Claude Desktop and your terminal work count toward the same plan usage. To view it, click the usage ring in the Code tab. You'll find the ring in one of two places: under the prompt box, or next to your name at the bottom of the sidebar. Plan usage is also a different measure from how full one session's context window is, which you can print in the chat by typing `/context`.